Later archiving, pausing, and editing don't survive a restore: with a self-hosted Claude Managed Agents backup from 0.20.0 or later, scheduled deployments go back to running on the backup's schedules. Prevent that by pausing all of them while no server has started yet. The SQL targets rows of the `deployments` table that are neither archived nor already paused, sets `paused` to true, and clears `next_run_at`:

```sql
UPDATE deployments SET paused = TRUE, next_run_at = NULL
  WHERE archived_at IS NULL AND NOT paused RETURNING id;
```

Keep what it prints, because that's the list of IDs you paused.